A new hire at a web agency sees Claude Code skip an action with a note that its safety check is `temporarily unavailable`. He opens his settings, convinced that he has lost access to automatic approvals and needs to reconfigure something.

His settings can stay as they are. The note comes from auto mode, in which a classifier model decides whether to approve an action automatically, and it means that model couldn't be used at that moment. A transient failure is unrelated to auto mode eligibility and needs no settings change.

The fix is to retry after a few seconds. Claude sees the same message he does and usually retries on its own. If the retries keep failing, he can continue with read-only tasks, such as having Claude review the code, and come back to the blocked action later.